**Making every article sound like the house style**

A cycling magazine wants generated drafts to read like its twenty-year archive. An engineer proposes training a model further on those back issues, and the editor asks what that would really do.

The technique is called fine-tuning: a pretrained language model receives more training on additional data. As a result, it begins to represent and mimic the patterns and characteristics of that dataset. This can be useful for adapting a model to a particular domain, task, or writing style, and the magazine's goal falls in the last category.

It calls for care, though. The team would need to examine the archive itself and weigh the potential impact on the model's performance and biases. If they plan to use Claude, note that the Claude API does not currently offer fine-tuning; interested customers should ask their Anthropic contact.